**Q: My tools execute in my own process via the Anthropic SDK's tool runner. Can I see those runs in OpenTelemetry without writing spans by hand?**

Yes, that is what SDK tracing provides. The Anthropic SDK emits OpenTelemetry spans, the units that make up a trace, in your application. It emits them for each request it sends and for each tool that its tool runner runs, so your local tool executions are covered alongside the outgoing calls.

SDK tracing is the application-side half of Claude Platform's OpenTelemetry support. The other half, API tracing, consists of spans that the Claude API sends to your observability platform for the model requests and tool uses that the API itself runs.